# Decision Guide: Adopting Anthropic's Commerce Agent Blueprint

Anthropic's commerce agent blueprint packages harnesses, patterns and guardrails for building shopping and merchant agents on Claude. Anthropic says these are what an engineering team needs to get a commerce agent running in days. Adopting it involves a few choices.

**Do you want to evaluate before committing engineering time?** The blueprint launched with live demos for each vertical and with an engineering deep-dive on how it was built, in time for holiday season planning. A self-guided demo shows the shopping agent and the merchant agent running before any code is written.

**Which building approach will you use?** The repository's implementations are complete and working, and they can be built in three ways:

- the Messages API
- the Agent SDK
- Claude Managed Agents, which was labeled beta at launch

Whichever you choose, Claude Code is the tool Anthropic points to for tailoring the agents to your catalogs, policies and brand.

**Where will it be deployed?** Anthropic says the code deploys wherever you already build with Claude. The named options are the Claude API, Amazon Bedrock, Microsoft Foundry and Google Cloud Vertex AI, so a team already using Claude through Amazon Bedrock, for example, can deploy there.

**Will you work with a partner?** Anthropic's solutions and ecosystem partners are another route. Accenture, Mastercard and Visa are three that it names, and they are working with Anthropic so that clients and merchant communities can put the blueprints to use.